**Q: NRI works with a lot of industries. How do the different teams share what they learn about generative AI?**

Nomura Research Institute (NRI) uses its AI Center of Excellence (AI-CoE) for that. According to Anthropic's case study on NRI's use of Claude, the AI Center of Excellence coordinates knowledge sharing between industry teams so that solutions are deployed efficiently while security standards are maintained. NRI applies its generative AI expertise across four sectors: securities, banking, distribution and manufacturing. The case study says this wide implementation helps address Japan's labor shortage while modernizing operations for major clients.